**Q: Our fleet runs mixed versions of Claude Desktop on 3P. If I add `headersHelperArgs`, will every device hand those arguments to my script?**

No. `headersHelperArgs` is the list of arguments that a `managedMcpServers` entry passes to its headers helper script, the `headersHelper` script that prints the auth header. A version of the app that does not know this setting passes none, so your script can be started without the arguments it depends on.

Write the script to fail when a needed argument is missing:

```sh
#!/bin/sh
if [ -z "$1" ]; then
  echo "missing required argument" >&2
  exit 1
fi
```

With this check, a device that passes no arguments gets a failure from the script instead of a header built from absent input.